An operations lead at a marketing agency is asked to look over a social publishing add-on for Claude before his colleagues start using it. His question is simple: what does the package contain, and does it come with its own server or only with instructions?

For A1 Lane, the plugin in the Claude marketplace that drafts, schedules and publishes social posts and videos, the listing answers in one sentence: it "bundles the hosted A1 Lane MCP server with workflow skills and slash commands." That makes three parts in a single plugin. The first is the A1 Lane MCP server, which the listing describes as hosted. The second is a set of workflow skills, and the third is a set of slash commands. He can tell his team that the A1 Lane plugin supplies the server, the skills and the commands together as one bundle.